Each term, a university timetabling tool has Claude move hundreds of classes between rooms, overwriting the old assignments as it goes. One bad move surfaces only when two lecturers arrive at the same hall.

Jobs like this call for verifiable intermediate outputs in the Agent Skill (the `SKILL.md` instructions and scripts that guide the task). The pattern is named plan-validate-execute. Claude first writes a plan in a structured format, a script validates that plan, and only then does Claude execute it. It is recommended for batch operations, destructive changes, complex validation rules and high-stakes operations.

Room reassignment is both a batch and a destructive change. The developer instructs Claude to record every proposed move in a plan file and supplies a script that flags double bookings. Problems get found before any assignment is overwritten.